**Q: I exported the ADMX template from Claude Desktop's third-party setup window and none of my values came along. Did the export break?**

It worked as designed. The **Export** menu of Claude Desktop's in-app configuration window offers two schema-only templates, and you supply the values elsewhere:

- **ADMX template (`.zip`)** is for Intune or Group Policy. You enter the values in the management console.
- **Profile Manifest (`.plist`)** is for a profile editor such as iMazing Profile Editor or ProfileCreator. You enter the values there to build the profile that your MDM (mobile device management) tool installs.

The same menu also offers a `.reg` policy file for Intune, Group Policy, or any Windows MDM, and a `.mobileconfig` profile for Jamf or any macOS MDM.